A tabletop role-playing publisher has Claude draft very long adventure modules in bulk. The developer wants two things: a way to carry on a lengthy draft in a follow-up call, and control over how long the server works on each request. Both rely on beta features.

In the Message Batches API, which processes Messages requests asynchronously, the first is available and the second is not. Most beta features can be used in batch requests, and Resumable Messages is one of them. It is in beta and continues a long response in a later request, which suits a module that needs more than one pass.

The server timeout parameter `server_timeout_minutes`, also in beta, is not accepted. A batch request uses the default server timeout, and including the parameter returns a validation error. The developer removes it from every batched request.